A solutions architect at a retail group, Mei, is drafting questions for the review meeting that closes an AI trial. One branch used the tool daily while another barely touched it, and several technical problems appeared only after launch. Anthropic's Enterprise AI Transformation Guide describes what such a pilot post-mortem should cover.

On the technical side, it says to probe system reliability, integration snags, data quality surprises, and infrastructure needs that only became apparent under real-world conditions. On the human side, the guide says that understanding user adoption "requires detective work" and poses two questions: why did some teams embrace the technology while others quietly resisted, and what practical barriers emerged? Mei can build her agenda in two parts, taking the four technical topics first and then asking both branches what drew them to the tool or kept them away.